Scheduled runs yield to people's messages when every self-hosted Claude Managed Agents server is busy. A run from a scheduled deployment (an agent run at set times) is held for at most 30 minutes, and then it starts. If the same schedule comes due several times during the wait, it runs only once. Frequent delays of this kind have two remedies: add a server, or raise `scheduler.max_concurrent_turns`.